`CLAUDE_AGENT_SDK_DISABLE_BUILTIN_AGENTS`, when set to `1`, disables every built-in Claude Code subagent type, including Explore and Plan. It applies only in non-interactive mode, meaning runs with the `-p` flag, and suits SDK users who want a blank slate. The `general-purpose` subagent is removed too. That is the one Claude Code runs when an Agent tool call leaves out `subagent_type`, so such a call fails with `subagent_type is required`.